Sofia reviews workflow changes for a mobile game studio. A pull request adds a Claude assistant to the repository, logging in through the studio's cloud account, and she is checking which GitHub permission that login depends on before she approves it.

The line to look for is `id-token: write`. Claude Code Action (`anthropics/claude-code-action`), which lets Claude answer questions and implement code changes on PRs and issues, reaches AWS Bedrock, GCP Vertex AI and Microsoft Foundry through OIDC (OpenID Connect) authentication. A workflow that uses any of these must grant that permission, which the documented examples mark as required for OIDC:

```yaml
permissions:
  id-token: write # Required for OIDC
```

The same permission appears in all three example workflows, so Sofia checks for it whichever cloud her studio uses. All three providers use OIDC exclusively in this action.